Suppose two or three colleagues want to try a mod you built for Claude Code. Creating a marketplace is unnecessary for a group that small. Since a mod is a Claude Code plugin, you can hand over its files directly: give them a `.zip` of the plugin, or the plugin's directory itself. Marketplaces come into play for a team or a wider audience.